The lead-plus-specialists shape in Claude Managed Agents (beta) is a coordinator agent with a roster of narrowly defined agents, and it also fits a pipeline of different specialists. In a document pipeline, a fast extractor, for example on Claude Haiku 5.5, writes one JSON file per input document. A verifier checks each file against the document it came from. The lead applies the corrections and writes the final table to `/mnt/session/outputs/`. Each task needs its input and output paths spelled out, because threads share the filesystem and not the conversation.